Verdicts is the part of the `PLAN.md` template in Anthropic's single-agent-loop-kit where each agent of a multi-agent system is judged. It is a table with these columns:

```markdown
| Agent | Verdict | Why, in one sentence | Evidence | Confidence |
```

Below the table comes a list of the glue that goes away as subagents fold, that is, as each becomes a skill and tools in the main agent. The template names routers, classifiers, planners and context passing as that glue.